Claude-issued auth (beta; Enterprise-managed auth on Team and Enterprise plans) signs only for current members of a Claude organization. Removing someone from the organization stops Claude from signing that person in to connected services. Access already granted at a service, however, lasts until it expires. Admins need to remove the person from each connected service before the email address is reused. Otherwise a new person with that address could be signed in to the old account.